**Worked example: a non-lawyer prepares a counter-notice**

Suppose a video creator in Scotland, who is not a lawyer, has had a clip removed after a DMCA §512 notice and holds a license for the music in it. She uses counter mode of the takedown skill in Anthropic's ip-legal plugin (claude-for-legal repository).

Her draft needs all four §512(g)(3) elements that the skill lists. These are her physical or electronic signature; identification of the clip and the URL where it sat before removal; her statement under penalty of perjury of a good faith belief that it was removed or disabled as a result of mistake or misidentification; and her name, address and telephone number, with consent to federal district court jurisdiction and acceptance of service of process.

Before delivery she meets a warning headed "BEFORE THIS COUNTER-NOTICE GOES ANYWHERE". It says the document is both a statement under penalty of perjury and a consent to federal court jurisdiction. Signing is a jurisdiction admission: consent to be sued in the claimant's judicial district or, for someone outside the US like her, designation of a district. The warning adds that the perjury statement is real and that §512(f) liability applies to counter-senders as well as senders.

Because she is a non-lawyer, the skill has Claude ask whether she has reviewed this with a licensed attorney, solicitor, barrister or other authorised legal professional, explain that licensed professional judgment is needed here rather than Claude's review, and generate a one-page brief. The referral list covers professional regulators (state bar in the US, SRA/Bar Standards Board in England & Wales, Law Society in Scotland/NI/Ireland/Canada/Australia), law school IP clinics and the ABA IP section (US).